`excludedCommands`, under Claude Code's `sandbox` settings, is the fix when `gcloud` or `az` reports missing credentials in the Bash sandbox. Add only the commands you need, which then run with your full access:

```json
["gcloud projects list", "az account show"]
```

Don't allow writes to `~/.config/gcloud` or `~/.azure`. A sandboxed command could leave code in either folder that the tool later runs outside the sandbox.